An allow rule in Claude Code can work for the rest of a session and then be gone in the next one. Since Claude Code 2.1.323, released on November 12, 2026, this has happened when the rule appears to contain a secret, or when its destination would be a `settings.local.json` tracked by git. Such rules were made session-only and left unsaved, even though the user picked the "don't ask again" option.